A queue worker written in PHP sends jobs to the Claude API and has to decide in code what kind of failure a job ran into. The Anthropic PHP SDK supports this with a classification attached to the thrown exception, so the worker can store it next to the job:

```php
try {
    $message = $client->messages->create(
        model: 'claude-opus-5-6',
        maxTokens: 16000,
        messages: [['role' => 'user', 'content' => $jobText]],
    );
} catch (\Anthropic\Core\Exceptions\APIStatusException $e) {
    $failureKind = $e->type?->value;
}
```

Here `$failureKind` may hold `"overloaded_error"` or another type string. The class being caught is `\Anthropic\Core\Exceptions\APIStatusException`, and the property being read is `->type`.